Seven add-ons are available to someone who already has Sentry errors turning into pull requests through Claude Managed Agents: grading with Outcomes, starting from Seer webhooks, swapping in `SessionToolRunner`, hearing about a lapsed grant, posting to Slack, a custom tool for a feature flag, and running on a schedule in place of webhooks. Claude should hold these back until the basic fix path runs, and the user chooses among them. That ordering is written in the CLAUDE.md of the Sentry autofix quickstart in the anthropics/claude-quickstarts repository.